Nadia spends most weeks deep in individual matters as counsel for a telecom provider, and she rarely remembers to check what regulators have published in the meantime.

The `regulatory-legal` plugin in Anthropic's claude-for-legal repository separates two kinds of help. Interactive skills run when she invokes them, for when she is working a matter. Scheduled agents run on their own timetable, for what moves while she isn't looking.

The plugin's scheduled agent is `reg-change-monitor`. It watches regulatory feeds, filters them by the materiality threshold (the user's definition of what matters, learned during the cold-start setup interview), flags changes against the policy library and posts a digest. Its default cadence is weekly, or daily if the regulatory environment is active. Nadia gets a filtered digest without having to run a command.